**Audit Trail and Regulatory Compliance**

Audit Trail and Regulatory Compliance are the last two numbered parts of the audit justification document from the Prior Authorization Review skill in anthropics/healthcare. The Audit Trail lists the MCP connectors and data sources consulted, the review timestamps (request received, assessment completed, total review time) and three quality metrics: clinical extraction confidence, overall assessment confidence and average criteria evaluation confidence. Regulatory Compliance contains a Decision Policy Matrix checklist covering provider verification, code validation and criteria evaluation results, plus appeals process information where applicable for DENY decisions.